**At what moment should I snapshot `messages` so that an async tool conversation can be continued tomorrow?**

Save it immediately after your cleanup step has ended the open calls, and do so whether the loop finished normally or failed. In Anthropic's "Build an async tool loop" tutorial for the Claude Messages API, the cleanup step adds unsent final results and `failed` results for stopped background calls to `messages`. It makes no API request with them, and the tutorial program then exits and discards the list.

Those results therefore do nothing in the tutorial itself. They start to matter in an application like yours, which stores the history and sends the conversation to Claude again later.